**I bought too many Claude usage credits. Can I return them?**

*I've run Claude on a paid plan for a long time and overbought credits this month. What's the refund policy?*

Overbuying isn't grounds for a refund. On Pro, Max, and Ultra plans, purchases of usage credits (the funds that pay for use beyond your included limits) are non-refundable, and that includes canceling your subscription or deleting your account. The two general exceptions are cases where local law requires a refund and cases of fraud. Separately, unused credits bought directly from Anthropic are refunded when you upgrade to Team in place, move your personal account to an organization, close it with Start fresh, or the account closes at a domain claim deadline.